**Can I upgrade the executor now and the advisor next sprint?**

*We run the beta advisor tool, where the main model gets advice from a second one. I'd like to stage the rollout: main model to Claude Fable 5.2 first, advisor unchanged for a while.*

Staging it that way breaks the requests unless your advisor is already one of two models. When Claude Fable 5.2 is the executor (the main model), the advisor tool accepts only Claude Fable 5.2 or Claude Mythos 5.2 as the advisor, and any other choice returns a 400 error.

Ship both edits in one change: the executor becomes `claude-fable-5-2`, and the advisor's `model` becomes `claude-fable-5-2` or `claude-mythos-5-2`. Claude Mythos 5.2 is available only to organizations verified through Anthropic's verification programs.